**`data` rows in the Get Artifact Activity response**

The `data` array returned by the Claude API endpoint `GET /v1/organizations/analytics/artifacts` holds one row per bucket. `artifact_type` and `is_shared` identify the bucket. `artifacts_created_count` is the number of artifacts created in it on the requested day, `distinct_user_count` is the number of distinct users who created them, and `published_artifacts_created_count` counts those that have been published.

```json
{
  "artifact_type": "text/markdown",
  "artifacts_created_count": 0,
  "distinct_user_count": 0,
  "is_shared": true,
  "published_artifacts_created_count": 0
}
```